# Lookup table: removed names in `@anthropic-ai/sdk` 1.0.0

Version 1.0.0 of the TypeScript SDK is the first to use Claude API version `2026-10-21`. Find the name your code still uses, then apply the matching fix.

| Name in your code | Status | Fix |
|---|---|---|
| `compactionControl` in `toolRunner` | Not in the parameters type, so TypeScript reports an unknown property | A |
| `@anthropic-ai/sdk/lib/tools/CompactionControl` | Module removed | Delete the import, then A |
| `betas` in `Anthropic.ModelListParams` | Property removed | B |
| `betas` in `Anthropic.ModelRetrieveParams` | Property removed | B |

The `compactionControl` option was already unusable in v0.129.0, where passing it threw an `AnthropicError`.

**Fix A: server-side compaction.** Compaction summarizes the conversation. To have it happen automatically at a token threshold, give the tool runner both of these options:

```typescript
const runner = client.beta.messages.toolRunner({
  // ...
  betas: ["compact-2026-01-12"],
  context_management: {
    edits: [{ type: "compact_20260112", trigger: { type: "input_tokens", value: 100_000 } }]
  }
});
```

Copy the two identifiers carefully. The beta in `betas` is spelled `compact-2026-01-12`, while the edit type in `context_management.edits` is spelled `compact_20260112`. The `input_tokens` trigger accepts nothing below 50,000 tokens. Further options include `pause_after_compaction` and custom `instructions`.

**Fix B: the beta Models namespace.** The same Models methods exist on `client.beta.models`, and they take `betas` there:

```typescript
// Before
const page = await client.models.list({ betas: [beta] });

// After
const page = await client.beta.models.list({ betas: [beta] });
```